Before a change is written, Claude asks the seller to approve it, and by default it does so for each change. This is how Anthropic's changelog entry of September 15, 2026 describes the handling of changes in a beta plugin whose 37 skills include CRM updates. The plugin with this approval default is Salesforce in Claude.